`files` in the Anthropic Python SDK call `client.organization.plugins.create()`, part of the Claude Enterprise Plugins API, accepts `(filename, file)` tuples. The first element keeps the file's path within the plugin. A bare file object would be sent under its base name only, so use tuples for individual files. This example also targets a named marketplace:

```python
client = anthropic.Anthropic()

with (
    open(".claude-plugin/plugin.json", "rb") as manifest,
    open("skills/account-research/SKILL.md", "rb") as skill_md,
):
    plugin = client.organization.plugins.create(
        files=[
            (".claude-plugin/plugin.json", manifest),
            ("skills/account-research/SKILL.md", skill_md),
        ],
        marketplace_id="marketplace_01Lp8uM5qS1yG6tV3aW4kQ7r",
    )
```